# Code review: labeling local sessions by product

This Python function labels local session objects returned by the Claude Compliance API, parsed from JSON into dictionaries.

```python
LABELS = {"cowork": "Cowork", "claude_code": "Claude Code"}

def describe(session):
    key = session["id"].split("_")[1]
    surface = session["product_surface"]
    if surface.startswith("office_agents"):
        return key, "Microsoft 365"
    return key, LABELS[surface]
```

**Splitting the ID.** The `id` begins with `clls_`, but it is an opaque string whose format may change without notice. It is already unique within the parent organization, so keep it whole.

**Calling `startswith` on null.** `product_surface` names the product the session ran in, and it is `null` when the surface was not recorded.

**Mislabeling Google add-ins.** The `excel`, `powerpoint`, `word` and `outlook` values under `office_agents/` identify Claude for Microsoft 365 apps. `office_agents/google_docs`, `office_agents/google_sheets` and `office_agents/google_slides` are the Claude add-ins for Google Docs, Google Sheets and Google Slides. Bare `office_agents` can be either family, with the app not identified.

**A closed lookup.** The table has `cowork` (Cowork in Claude Desktop on the user's machine) and `claude_code`, but lacks `claude_science` and `claude_in_chrome`, the built-in chat of the Claude in Chrome browser extension. New values also appear as coverage expands, so unrecognized ones should pass through as opaque.

```python
LABELS = {
    "cowork": "Cowork",
    "claude_code": "Claude Code",
    "claude_science": "Claude Science",
    "claude_in_chrome": "Claude in Chrome",
    "office_agents/excel": "Microsoft 365: Excel",
    "office_agents/powerpoint": "Microsoft 365: PowerPoint",
    "office_agents/word": "Microsoft 365: Word",
    "office_agents/outlook": "Microsoft 365: Outlook",
    "office_agents/google_docs": "Google Docs add-in",
    "office_agents/google_sheets": "Google Sheets add-in",
    "office_agents/google_slides": "Google Slides add-in",
    "office_agents": "Microsoft 365 or Google add-in",
}

def describe(session):
    surface = session["product_surface"]
    if surface is None:
        return session["id"], "not recorded"
    return session["id"], LABELS.get(surface, surface)
```